Fatima plans events and has used one long Claude conversation for a three-day conference: venue notes at the start, then catering, speaker schedules, and travel. The chat has become very long, and she has heard that Claude condenses older messages as a conversation grows. She worries that the venue's loading-dock hours, discussed near the beginning, are gone.

They are still there. On paid Claude plans with code execution enabled, Claude automatically summarizes earlier messages when a conversation approaches its context limits, and the full chat history is preserved. Claude can reference that history even after summarization has happened. Fatima is on a paid plan with code execution enabled, so she can ask in the same conversation about the loading-dock hours from the start of the chat rather than retyping the venue notes.